With a terminal in one window and the Claude Console in another, a developer at a boatyard is registering a private Kubernetes cluster for a repair-quote drafter. The plan is to copy the cluster's whole key output across and never think about it again. Both halves of that plan need correcting.

For an `inline` federation issuer in Workload Identity Federation (WIF), where the cluster's signing keys (the JWKS) are pasted in, fetch them from inside the cluster:

```bash
kubectl get --raw /openid/v1/jwks
```

Only the contents of the returned `keys` array go into `jwks.keys`. The surrounding `{"keys": [...]}` wrapper stays out.

The pasted keys also become the developer's responsibility. When the cluster rotates its service account signing key, which is rare and typically happens only during cluster upgrades, Claude API token exchanges fail with a signature error until the new JWKS is pushed to the issuer.